**How do I customize a math-proof run: different folder, fewer rounds, different thinking effort for sub-agents?**

In Anthropic's math-proof plugin for Claude Code, options go before the problem. `DIR=path` selects another run folder, and `/math-proof:siege` accepts settings such as `MAX_ROUNDS=8`; its SKILL.md lists them all. For example:

```
/math-proof:siege MAX_ROUNDS=8 problem.md
```

Thinking effort is changed in a file. Copy the sub-agent's definition from the plugin's `agents/` folder into `~/.claude/agents/`, leave its `name:` line unchanged, and edit the `effort:` line. Your copy takes precedence over the plugin's version.